**Q: I'm adding an "abort" command to our internal Rust tool for Claude Message Batches. Does cancelling go through some other part of the SDK?**

No, it uses the handle you already have. In the Anthropic Rust SDK, `client.messages().batches()` returns one handle that creates batches, retrieves them, reads their results and cancels them. Pass the batch's id to `cancel`:

```rust
let batches = client.messages().batches();
let batch = batches.create(requests).await?;

// Later, when the abort command runs
batches.cancel(&batch.id).await?;
```

Your abort command needs the id of the Message Batch it should cancel, so save `batch.id` when `create` returns. The call follows the same pattern as `batches.retrieve(&batch.id).await?` and `batches.results(&batch.id).await?`, with the id passed by reference.